Tired of build output cluttering his diffs, a backend developer adds one line to `.gitignore` alongside his feature work. When he asks Claude to commit everything and open the pull request, it commits nothing.

This is how Claude Code's `/ship` command treats such files. `/ship` opens a pull request or merge request, and before committing it looks at each changed file's name. When a changed file configures git, CI, or a coding agent, as `.gitignore` does, it doesn't commit and prints `Your work changes files that can run code or set rules elsewhere`.

The developer commits the work himself, on a branch other than the default branch. After that he runs `/ship` again, typing the same arguments that he used the first time.